A platform engineer at a publishing house is writing a small HTTP wrapper that removes allow-or-block entries from the company's Claude Tag setup. The URL is finished, and he now needs to know which version and beta values to attach to the request.

Those entries are Bundle Domains, and the call is Delete Bundle Domain in the beta Claude API: `DELETE /v1/organizations/claude_tag/bundles/{bundle_id}/domains/{domain_id}`. It accepts two headers, both listed as optional. `anthropic-version` is a string, and `anthropic-beta` is an array of `AnthropicBeta` values. The documented curl example sends both, along with the API key as a bearer token:

```bash
-H 'anthropic-version: 2026-10-21' \
-H 'anthropic-beta: experimental-claude-tag-2026-10-21' \
-H "Authorization: Bearer $ANTHROPIC_API_KEY"
```

Setting these same values in his wrapper makes its requests match that example.